Dev owns a bike repair shop and has never liked software that makes him learn menus and command names. On a slow Wednesday he is worried about Friday's wages and has no patience for looking up which feature handles that.

With Anthropic's Small Business plugin for Claude, he does not need to memorize anything. He can type "I'm stressed about making payroll," and Claude picks the right skill from the plugin's 44 and walks him through it. Other days work the same way. "A customer is angry" or "who owes me money?" are enough to get started, because the plugin includes a router that understands plain English. Dev states the need in his own words, and choosing the skill is Claude's part.